A workspace's spend limits and its rate limits on Claude Platform are configured separately in the Claude Console. There is no single page for both: spend limits are set on one Console page and rate limits on another. Applying both kinds of limit to the same workspace therefore involves a visit to each of the two pages.